A landscape gardener signed up for Claude in a web browser at home, where he drafts quotes. Out at a client's property he installs the app on his phone and wonders whether he has to register all over again.

He doesn't. One Claude account can be used across multiple devices, as long as he logs in with the same email address that he uses on his usual device. An account created in a web browser is reachable from the Claude mobile apps this way: he opens the app and enters that same address at login. If he uses "Continue with email" and clicks the emailed link on the phone that requested it, he is redirected automatically to his logged-in account.